A plumbing company has both QuickBooks and Xero connected, and its office manager wants revenue, expenses and overdue invoices in one report. She wonders which set of books the totals will come from.

Under the report-builder skill in Anthropic's Small Business plugin, Claude asks her which ledger is the source of record and takes totals from that one. This applies whenever two ledgers are connected. The ledger can be MYOB, NetSuite, QuickBooks, Xero or Zoho Books, whichever is connected. From it Claude pulls P&L (profit and loss) lines, revenue, expenses, AR (accounts receivable) aging, AP (accounts payable), and class and location splits. MYOB carries a limit: it provides P&L, AR and payables only, and it reaches three financial years back.